**Timeline of a `/new-sdk-app` run**

This sequence traces the instructions that the `/new-sdk-app` command, part of Anthropic's agent-sdk-dev plugin, gives Claude for creating a Claude Agent SDK application.

**Before starting.** Claude is directed to the official documentation, read through WebFetch, with the overview at https://docs.claude.com/en/api/agent-sdk/overview as the opening page. The user's language choice determines the next one: https://docs.claude.com/en/api/agent-sdk/python for Python, https://docs.claude.com/en/api/agent-sdk/typescript for TypeScript. Guides relevant to the user's needs are read as well, among them Sessions, Subagents, MCP integration, Custom Tools, Permissions, and Streaming vs Single Mode.

**Requirements.** Questions go out singly, in the order language, project name, agent type, starting point, tooling choice.

**Planning.** The answers feed a six-part plan: project initialization, a check for latest versions, SDK installation, starter files, environment setup, and one optional item. That last item is an offer to create a `.claude/` directory to hold agents, commands and settings, together with a question about whether the user wants any example subagents or slash commands.

**Implementation.** Work begins after the user confirms the plan. Files are created, dependencies are installed, and a working example based on the agent type is written.

**Before finishing.** The command forbids calling the setup complete until the code verifies successfully. A TypeScript project must pass this check:

```bash
npx tsc --noEmit
```

All type errors have to be fixed until the check reports none. A Python project has its imports verified and is examined for basic syntax errors.